**Q: Our tool-change time in the plant settings is honestly a guess somebody made. Will that quietly skew the comparisons in quote-build?**

A: The quote-build skill in the Claude for Manufacturing plugin is written to surface it. A guessed plant value carries the tag `Basis: assumed`. When such a value accounts for more of the gap between two hour estimates than the variance threshold, it is named as a driver of the variance, with that tag. The skill's own illustration is a tool change: 0.5 min across fourteen tool changes is seven minutes a piece, and if the measured value is 0.15 min, that assumption is most of a 36% gap. The aim is for the estimator to see that the plant's own default, not the cutting, is the variance.